**Branding on the output from Claude's Sight Reading plugin?**

There is some. The PDFs and pages that the Sight Reading plugin produces carry a credit to SightTune and a mention of SightTune's iPad app. This applies to both kinds of output: the printable PDF of engraved piano sight-reading exercises and the page that plays those exercises aloud. If you print exercises from the plugin and hand them to a student, expect the SightTune credit and the note about its iPad app to be on them.